**Old tunnel client: serving now, rereading the token on restart**

The old tunnel client is the container that was already running when a Docker Compose connect token switch began on a Claude Enterprise MCP tunnel. If the second tunnel client, started to pick up the new token, fails, the old one keeps serving. A restart changes what it uses: it then reads whichever token is stored in `data/connect-token`, which the switch has already replaced. Put the old token back in that file whenever the cause can't be corrected immediately.